# How to set up a Go project for an MCP weather server

The Go version of the Model Context Protocol (MCP) tutorial "Build an MCP server" produces a weather server with two tools, `get_alerts` and `get_forecast`. Tools are functions that the LLM can call with user approval. Both tools draw their data from the National Weather Service API, and the finished server is connected to Claude for Desktop, which acts as the MCP host. You should already be familiar with Go and with LLMs like Claude.

**1. Check the toolchain.** The project needs Go 1.25 or higher. If Go is missing, download it from go.dev at https://go.dev/dl/, then confirm the installation:

```bash
go version
```

**2. Create the project.** On macOS or Linux, make a directory, initialize a module named `weather`, fetch the dependency and create the server file:

```bash
mkdir weather
cd weather
go mod init weather
go get github.com/modelcontextprotocol/go-sdk/mcp
touch main.go
```

In Windows PowerShell, only the first and last commands change. Type `md weather` where the list has `mkdir weather`, and `new-item main.go` where it has `touch main.go`. The `cd`, `go mod init` and `go get` lines are identical on all three platforms.

**3. Import the SDK.** The `go get` line installs the MCP Go SDK. The path that you passed to it is also the import path, so `main.go` refers to the SDK like this:

```go
import "github.com/modelcontextprotocol/go-sdk/mcp"
```

At this point the `weather` directory holds a Go module with the MCP Go SDK as a dependency and a `main.go` file, which is where the code for the two tools goes.